**Error code `plugin_limit_exceeded`**

`plugin_limit_exceeded` is an HTTP 400 error code returned by Update Bundle Plugins, the beta Claude API method that replaces a Claude Tag Bundle's Plugins. It occurs when the update adds an entry and the resulting list would hold more distinct entries than the limit. That limit is 200 distinct entries in `plugin_ids`, and it applies when the update adds an entry.